`snapshot` is an optional boolean field in the object forms of the TypeScript Agent SDK's `systemPrompt` option. Setting `snapshot: false` rebuilds the system prompt on every request instead of reusing the prompt that the session recorded on its first request. The `claude_code` preset object accepts the field directly. For a custom prompt, it has to be set through the `{ type: 'custom', prompt }` form. Both the `snapshot` field and the `{ type: 'custom' }` form require TypeScript Agent SDK v0.3.257 or later.

```typescript
const options = {
  systemPrompt: { type: "custom", prompt: "You triage bug reports.", snapshot: false },
};
```